Several engineers who run Model Context Protocol (MCP) servers at their companies want a regular forum to compare problems. Amara, who is organizing it, copied another group's responsibility list and got stuck, since her group will not own spec sections or ship code.

Her forum fits an MCP Interest Group, which facilitates discussion and knowledge-sharing to identify problems and gather requirements. In the charter template from SEP-2149 (a Final process proposal created 2025-01-15), an Interest Group's In Scope list holds two things: the topic areas for discussion, and the types of output the group produces, such as problem statements, use cases and recommendations.

Amara drops the borrowed items about specification work and reference implementations, which belong to Working Group charters, and lists her topics and outputs instead. SEP-2149 is a historical record, so post-finalization changes are not reflected in it.